**Q: Several of us are Owners in our Claude Enterprise organization, and someone seems to have toggled the Anthropic marketing emails for members. Is that kind of change logged anywhere?**

It is, in two places. Every change to the "Email updates from Anthropic" setting is recorded in your organization's audit log and in the Compliance API. That applies to turning it off and to turning it back on.

These records are useful because members aren't notified when the setting changes, and the switch shows only the current state. Keep in mind that Owners, Primary Owners, and members with a custom role that includes Owner access are all able to change it.